**I'm new to all this and my Mac isn't exactly recent. What do I need to have in place before MacOS-MCP will run?**

The Claude marketplace listing for MacOS-MCP, an MCP server that lets AI agents interact with the macOS desktop, sets four minimum requirements. The operating system must be macOS 12 or higher, which is the first thing to check on an older Mac. Python must be version 3.11 or higher. The UV package manager is required, since MacOS-MCP uses it to run the package in a managed Python environment. Finally, Accessibility permissions must be granted to the terminal or application that runs the MCP server, so the permission goes to whichever program launches it.